Before writing her own checklist for marketing reviews, product counsel Ngozi wants to know whether lawyers elsewhere have already built something for her kind of work. The legal-builder-hub plugin in Anthropic's anthropics/claude-for-legal repository has a command for browsing community legal skills, so that a user can see what other practitioners have built for their practice area:

```
/legal-builder-hub:registry-browser
```

The skills live in registries, which are GitHub sources that the plugin browses. Out of the box the plugin watches one registry, lpm-skills, which covers legal project management. If Ngozi hears from a colleague about another registry, she uses the same `/legal-builder-hub:registry-browser` command to add it, since that command is also how users add registries beyond the default one.